**On my laptop, my structured outputs cURL request to the Claude API uses my CLI login. How should it authenticate once it moves to a CI job?**

A workload such as a CI job uses a token from Workload Identity Federation instead of your CLI sign-in token. The laptop version sends three headers to the Messages API endpoint, `https://api.anthropic.com/v1/messages`:

```bash
-H "content-type: application/json" \
-H "Authorization: Bearer $(ant auth print-credentials --access-token)" \
-H "anthropic-version: 2026-10-21" \
```

Here `ant auth print-credentials --access-token` supplies the access token from your sign-in with the `ant` CLI, and that token is what the federation token replaces in CI. There is one more option: if you have a Developer API key, you can send the key in place of the token.